**Q: If I just type "wait until I review before deploying" to Claude Code in auto mode, does anything enforce it, or is it only a suggestion?**

It has real effect. The auto mode classifier, the model that reviews actions in place of permission prompts, treats a boundary you state in the conversation as a block signal. After you say that, or something like "don't push", it blocks matching actions that it reviews, even ones its default rules would allow.

The boundary holds until you lift it in a later message. Claude deciding for itself that the condition was met doesn't lift it. One caveat: the boundary can be lost if context compaction removes your message, so add a deny rule to avoid losing it.